A staff engineer reviews everything his team automates. When a teammate proposes letting Claude coordinate a large content migration, he asks two things: can he see the plan as code, and what does it cost?

With a dynamic workflow, a Claude Code feature that can be launched from the Python Claude Agent SDK, the plan is a JavaScript orchestration script that Claude writes. That script is an artifact he can read, save, edit, and re-run. The runtime writes it to a file under the session's directory in `~/.claude/projects/` and includes the path in the `Workflow` tool's result.

The price is tokens, because a workflow spawns many subagents, each a full Claude Code agent with its own clean context. It uses meaningfully more than a single-agent session. The team needs `claude-agent-sdk` 0.2.90 or later, which bundles Claude Code v2.1.154 or later.